During code review on an internal release-notes bot, a reviewer notices that none of the calls to Claude Managed Agents mention a beta header. He asks which methods are covered by default and which ones the author forgot.

Managed Agents, the Claude Platform beta feature that runs agents with a container per session, is enabled by the header `managed-agents-2026-04-01`. The Anthropic SDK sets it automatically on six method groups:

- `client.beta.agents.*`
- `client.beta.environments.*`
- `client.beta.sessions.*`
- `client.beta.vaults.*`
- `client.beta.deployments.*`
- `client.beta.deployment_runs.*`

The bot only creates an agent once, starts sessions and uses a vault, so the author forgot nothing. The reviewer should look twice at calls outside that list. `client.beta.memory_stores.*` gets a different header, `agent-memory-2026-07-22`, automatically, and `client.beta.files` does not add `managed-agents-2026-04-01` at all.